**Claude Tag's on/off settings**

**Enable Claude Tag in this workspace**, **Enable Claude Tag in this channel**, and **Respond in all channels** (or **Respond in channels**) on the **Slack** page are settings that an Owner or a Claude Tag admin can turn off. An Owner can also turn off **Enable Claude Tag in Slack** for the organization, or turn off direct messages. Turning any of them off stops Claude from responding where the setting is off and deletes nothing. Turning the setting back on resumes with the existing memory, routines, and sessions.